A token from your OpenID Connect issuer might keep group membership inside a nested claim, for example `teams` within `org`. A self-hosted Claude Managed Agents server can reach it through a JSON Pointer, which is a claim name with a leading `/`, such as `/org/teams`. Put that pointer in `groups_claim` of the `auth.issuers` entry, replacing the default `groups`. The claim that identifies the caller accepts the same pointer form in `subject_claim`, whose default is `sub`.